The developer of a language-tutoring app wants each lesson to run with a system prompt tailored to the learner's level. Her workaround is a separate stored agent for every level, each nearly identical to the others.

In the Claude Managed Agents beta, one agent is enough. An agent is the stored configuration and a session is a single run of it. The fields `model`, `system`, `tools`, `mcp_servers` and `skills` live on the agent and are not top-level fields of a CreateSession request. The way to vary them per session is the `agent_with_overrides` form of the session's `agent` field, which can override any of those five locally:

```json
{
  "agent": {
    "type": "agent_with_overrides",
    "id": "agent_abc123",
    "system": "Tutor a beginner in Spanish. Use short sentences."
  },
  "environment_id": "env_abc123"
}
```

The request needs the header `anthropic-beta: managed-agents-2026-04-01`, which the SDKs add automatically for session calls.